**Which Managed Agents threads should cleanup code leave alone?**

Code that tidies up a multiagent session in Claude Managed Agents (beta) by archiving finished agent threads should pass over one group. For these threads, manual archiving is unnecessary at any time and impossible for as long as their run stays open, since the server takes care of it. They are the threads that belong to a workflow run, the server's execution of a workflow program that the session's primary agent wrote. A non-null `workflow_run_id` on a listed thread marks it as one of them.